**Telemetry is on but Prometheus is empty**

Even with Claude Code telemetry enabled, Prometheus may have no data to show. Running `docker-compose ps` reveals whether the Docker containers are up. A request to port 8888 verifies that Prometheus can reach the OpenTelemetry (OTEL) collector:

```bash
curl http://localhost:8888/metrics
```

Firewall issues blocking port 4317 are the remaining thing to look for. The troubleshooting guide in Anthropic's `claude-code-monitoring-guide` repository groups these checks under its common metric collection issues.